Claude Code 2.1.294 has a single changelog entry, and it concerns `prompt` hooks attached to the Stop and SubagentStop events. Anthropic's changelog says the release improved how these hooks are judged when they are written as instructions, and it gives "Carry on if the build is broken" as an example of that style. The stated effect of the change is that Claude is less likely to stop early.